A command missing from the bash allowlist is blocked by a security hook, file operations are limited to the project directory alone, and bash commands execute in an isolated environment provided by an OS-level sandbox. Those three layers together form a defense-in-depth approach to security. They are implemented in the files `security.py` and `client.py` of the Autonomous Coding Agent Demo, a project in Anthropic's claude-quickstarts repository.